Claude for Manufacturing is set up in conversation with Claude. Users on Team or Enterprise plans install the Anthropic plugin and tell Claude, "Set us up." Claude then asks which systems the team uses, tests the connectors that link it to those systems, and reports which of the plugin's skills can't fully run yet.